**Q: How does Claude see which browser tabs are open? Beta Messages API.**

The `list_tabs` tool in the `browser` toolset does that. It lists all open tabs and gives three details for each one: the tab's tab_id, its title and its URL. The tool's input type is `BetaBrowserListTabsInput`, and a call to it is a `BetaBrowserListTabsToolUseBlock` with `name: "list_tabs"` and `toolset_name: "browser"`. Other browser tools also refer to tabs by `tab_id`. For example, `close_tab` takes a `tab_id` naming the tab to close, and `read_console` accepts an optional `tab_id` naming the tab to act on.